**`claudeCode.newLook`**

`claudeCode.newLook` is the setting behind the **New Look** option in the Claude Code VS Code extension. It switches the design of the chat panel and of the sessions list, and it requires extension v2.1.333 or later. The default varies by install: it is on if you first installed the extension at version 2.1.339 or later in an up-to-date VS Code desktop app. A change needs a window reload.